"Report content" is the menu item for reporting a custom widget in Claude for iOS. To reach it, open the widget in Artifacts, or tap the widget on the Home Screen somewhere outside its buttons. Then tap "···" and choose "Report content." Custom widgets are the ones you ask Claude to make in a chat for an iPhone or iPad, and they are in beta on the Pro, Max, and Ultra plans.